Wei's Claude agent reviews product listings for a marketplace, fetching one listing after another in a single long task. He has written his own cleanup loop to strip out old listings, and he wants to know when a built-in alternative would act and what it would remove.

Context editing, in beta, clears out old tool results for him. Wei picks a token count or uses the default of 100,000. When a request grows past that count, the API replaces the oldest tool results with a short note saying that each result was removed. The API leaves the most recent few results as they are, so Claude still has the listings it fetched last.

This suits Wei's agent because Claude doesn't need a listing again after reviewing it, and every request must stay smaller than Claude's context window for the task to finish.